**Can I send `page=2` to a Claude API list endpoint to get the second page?**

No. Despite the name, `page` isn't a page number. It is an opaque cursor, a value you copy from a previous response. List endpoints return one page of results per response in a `data` array. On the many endpoints that use this scheme, `limit` sets the maximum items per page, and the response's `next_page` field holds the cursor for the following page. With the beta Sessions API:

```
GET /v1/sessions?limit=10
GET /v1/sessions?limit=10&page=<next_page value from the first response>
```

Repeat until `next_page` is `null`, which means no results remain. Some endpoints, such as the Models API and the Message Batches API, use `after_id` and `before_id` instead.